UpHome customers in the European Union who manage buildings, apartments and controllers in UpHome Admin can put questions about them to Claude. The access is read-only, which means Claude can look up information for an answer but cannot modify anything through the plugin. The plugin that provides this is UpHome Control, and its listing in the Claude plugin marketplace describes it this way: "ask about the buildings, apartments and controllers you manage in UpHome Admin."